What can a developer do when a classifier refuses a request that was sent to Claude Fable 5? Claude Platform supports retrying that request on another Claude model, and the means of doing so is the `fallbacks` parameter. A team that builds long-running agentic work on the legacy `claude-fable-5` model can use this parameter as its way of handling classifier refusals, with the retry going to a different Claude model.